**Annotated listing: a complete Go call through the tool runner**

The tool runner is a beta helper in Anthropic's SDKs that repeats the cycle of request, tool execution and tool result for you. This Go listing asks `claude-opus-5-6` one question. The tools `getWeather` and `calculateSum` are defined earlier in the program.

```go
client := anthropic.NewClient()
ctx := context.Background() // (1)

runner := client.Beta.Messages.NewToolRunner(
	[]anthropic.BetaTool{getWeather, calculateSum},
	anthropic.BetaToolRunnerParams{
		BetaMessageNewParams: anthropic.BetaMessageNewParams{
			Model:     anthropic.ModelClaudeOpus5_6,
			MaxTokens: 1024,
			Messages: []anthropic.BetaMessageParam{
				anthropic.NewBetaUserMessage(anthropic.NewBetaTextBlock(
					"Do I need a coat in Denver, CO? And what's 120 + 45?",
				)),
			},
		},
	},
)

finalMessage, err := runner.RunToCompletion(ctx) // (2)
if err != nil { // (3)
	log.Fatal(err)
}
for _, block := range finalMessage.Content { // (4)
	if textBlock, ok := block.AsAny().(anthropic.BetaTextBlock); ok {
		fmt.Println(textBlock.Text)
	}
}
```

1. The context is created up front because `RunToCompletion` takes one.
2. This call is for programs with no use for intermediate messages. It returns Claude's final message directly. Its counterparts are `runner.until_done()` in Python, `runner.RunUntilDoneAsync()` in C#, `$runner->runUntilDone()` in PHP, and a plain `await runner` in TypeScript.
3. A second return value carries the error, which must be tested.
4. `block.AsAny()` combined with a type assertion to `anthropic.BetaTextBlock` filters for text, so other block types print nothing.

*What the listing leaves out.* No limit on looping is set, so the runner continues until Claude sends a message without a tool use. To bound the number of iterations, set the option that Go names `MaxIterations`. The same option is `max_iterations` in its base spelling, `maxIterations` in C# and PHP, and `.maxIterations()` in Java.